Dmitri finished an extension proposal for the Model Context Protocol (MCP). Since it doesn't touch the core protocol, he assumed the Core Maintainers could decide on it whenever it was ready, and he is surprised to hear that he must wait.

MCP SEP-3398 (Release Cycle Updates, accepted 2026-10-14) applies one scheduled Core Maintainer review window to every type of SEP, the name for an MCP proposal. Process and extension proposals get no separate track. A single window simplifies scheduling, and SEP-3398 admits the trade-off: a process or extension proposal that becomes ready outside the window can be delayed.

The waiting time need not be idle. Working Group development continues year-round, and optional pre-review is available. Dmitri can use both to refine the proposal so that it is prepared when the next window opens.